**URL pattern of the Google managed offering**

Agent Platform hosts carry the requests for Claude Models on Google Cloud (Google managed). The host takes one of four forms:

```
aiplatform.googleapis.com
aiplatform.us.rep.googleapis.com
aiplatform.eu.rep.googleapis.com
{region}-aiplatform.googleapis.com
```

The path includes `.../publishers/anthropic/models/{model}`, and the URL finishes with either `:rawPredict` or `:streamRawPredict`.